**`error.details.error_code` in Download File responses**

`error.details.error_code` is the field of the response body that carries the specific error code when the Claude API's Download File endpoint (`GET /v1/files/{file_id}/content`, beta Files API) returns one of its own errors. Values such as `file_not_downloadable` and `file_expired` appear there. These codes are not the only possible failures: like any method, Download File can also return the general HTTP errors.